**After a week of experimenting with dreams in Claude Managed Agents, my workspace is full of memory stores I never created by hand. I archived every dream and half of them had failed anyway. Why are these still around?**

Those are most likely output stores. A dream (research preview) writes its results to a new memory store, separate from the input, and that store is managed independently of the dream. Archiving the dream doesn't touch it.

Failure doesn't remove it either. When a dream ends as `failed` or `canceled`, the output store persists with partial contents, which lets you inspect what was produced before the run stopped. To get rid of the ones you don't need, clean them up yourself through the Memory Stores API.